**Per-sub-query lists in search tool results for Claude**

A per-sub-query list is a search result layout with one list of passages for each sub-query, so a passage found by several sub-queries is printed several times. For a Claude API application, the cheaper layout prints each passage once, tags it with the queries that returned it, and keeps the label the model cites it by. A repeat should not be swapped for a pointer such as "already shown above", because the model may search again or drop facts it needed.